A finance analyst's command-line helper merges hundreds of spreadsheets, which takes several minutes. While debugging, the developer dumps a raw response and finds sentences from Claude that never appeared in the terminal.

The helper came from Anthropic's sample Python loop for async tools on the Claude Messages API, a feature that lets Claude keep working and tell the user what's happening while a slow tool runs in the application. The explanation is in the sample's printing step. It prints only `text` blocks. A response can also have `thinking` blocks, and text that comes back in one isn't shown.

The text isn't lost from the conversation, because the loop stores each response's whole `content` in `messages`. When output seems to be missing, check each block's type in the response, and change the printing code if the sample's `text`-only rule doesn't suit the helper.